Asked to summarize in one sentence what Anthropic may do with the company's AWS KMS key, a developer at a camping-gear marketplace hesitates over the asterisk in the policy.

The workspace-limited statement for Anthropic CMEK reads:

```json
{
  "Sid": "AllowAnthropicCMEKCrypto",
  "Effect": "Allow",
  "Principal": {
    "AWS": "arn:aws:iam::915198916910:role/anthropic-cmek-client-us"
  },
  "Action": ["kms:Encrypt", "kms:Decrypt"],
  "Resource": "*",
  "Condition": {
    "StringEquals": {
      "kms:EncryptionContext:anthropic:org_uuid": ["<ORGANIZATION_UUID>"]
    },
    "StringEqualsIfExists": {
      "kms:EncryptionContext:anthropic:compartment_uuid": ["<COMPARTMENT_UUID>"]
    }
  }
}
```

Its effect is `Allow`, and it grants two actions, `kms:Encrypt` and `kms:Decrypt`, on `"Resource": "*"`. The conditions supply the restriction: one holds the Anthropic organization ID, and the other holds the compartment IDs that identify the workspaces using the key. The developer's sentence becomes: this statement lets the `anthropic-cmek-client-us` role encrypt and decrypt, subject to our organization ID and listed workspaces. A key that already protects data needs one more statement.